**Q: I'm a product manager and I can't code. Could I get something out of Bolt that looks like our product rather than a generic template?**

That is the job of Bolt's design system agent. StackBlitz, the company behind the Bolt app-building tool, built the agent on the Claude Agent SDK so that product managers and designers can generate production-ready, on-brand prototypes without writing code. A design system is a company's shared set of guidelines, typography, spacing, layout and components. Once yours is in place inside Bolt, you select it, describe what you want in natural language, and the output follows your company's own components and styling. Anthropic's case study on Bolt described the agent as the tool's newest capability.